A short lifetime and aggressive rotation are what the Zoom plugin asks of the token that authorizes the SDK in a React Native app built on the Zoom Meeting SDK wrapper. That token is the Meeting SDK JWT, which the app supplies through `initSDK(jwtToken)`. The advice appears in the auth and token model of the Zoom plugin, a Claude plugin kept at `partner-built/zoom-plugin` in the GitHub repository `anthropics/knowledge-work-plugins`.